`disableBrowserExternalNavigation` takes a Boolean, and an administrator sets it in `managed-settings.json` to block external browsing in the Claude Code desktop app's Browser pane:

```json
{
  "disableBrowserExternalNavigation": true
}
```

The JSON Boolean `true` is the only value that takes effect. With `false`, external browsing stays on. The desktop app ignores every other value, and when the value isn't a Boolean at all, for example the string `"true"` or the number `1`, it also logs a warning. The terminal CLI does not read this key.